Priya has inherited a half-finished iPhone support screen that shows a Zoom virtual agent inside an embedded web page, and she wants to know the whole order of operations before she touches anything. The Zoom plugin for Claude, a partner-built plugin in Anthropic's knowledge-work-plugins GitHub repository, covers this in its virtual-agent skill, on an iOS concept page titled "iOS WKWebView Lifecycle". WKWebView is the webview that the iOS app presents.

The page lists seven steps:

1. Create the configuration and the user content controller.
2. Add user scripts.
3. Register message handlers.
4. Present the webview controller with the campaign URL.
5. Process callbacks.
6. Route navigation and external links.
7. Remove the message handlers at teardown.

Priya can compare the existing code with this sequence and mark whichever step is missing or out of place.